**How to Get a Grant Tradeoff Chart from Claude in Chat**

These steps apply to a conversation in Claude.ai.

1. **Gather your data, if you have any.** Nothing is strictly required. A spreadsheet listing amounts, rough success rates and deadlines is worth attaching, because it ties the chart to your actual pipeline. If you have no sheet, describe the funding landscape and Claude can fill the chart from what it knows about the major programs.

2. **Ask for the tradeoffs.** This prompt is a working example:

   > I'm planning grant submissions for next year and there are a lot of funders to choose between. Can you show me the tradeoffs in a way I can actually see — like, which ones are long shots for big money versus safer bets for smaller awards? Flag anything with a deadline coming up soon.

3. **Open the grants that interest you.** Each grant is a point on the chart. Click one and Claude expands its full profile underneath, leaving the chart where it is. Typing the request works as well:

   > The NSF CAREER dot — open it up. Deadline, page limits, what makes an application competitive.

4. **Keep a copy.** Move the pointer over the chart to bring up its options. You can copy it as an image, or save it as an Artifact if you expect to revisit it.